**Java dev here. What belongs in a create request for a Claude telemetry destination, and is the size cap in MB?**

It is in bytes. A telemetry destination tells the Claude API where to send OpenTelemetry spans, and the Admin API request that creates one carries your observability platform's endpoint URL, its headers, and a content size that the platform accepts. The field's spelling depends on the SDK language:

| Language | Field |
| --- | --- |
| Java, PHP | `traces.maxContentBytes` |
| C#, Go | `Traces.MaxContentBytes` |
| Default form | `traces.max_content_bytes` |

Creation is one method among several in the telemetry destinations API. The others list, test, change or delete destinations, and add or remove a single workspace. Use admin credentials for your platform when you add a destination.